Volunteers at a food bank type requests such as "Draft this week's pickup schedule" into a web form. The Go developer has the text in a string and needs to hand it to the scheduling assistant as something the user said.

In Claude Managed Agents, the text goes to a session (a run of an existing agent) as a user message event. The Anthropic Go SDK nests it in two unions: the event uses the `OfUserMessage` variant, and each item in its `Content` slice uses `OfText` for text.

```go
_, err = client.Beta.Sessions.Events.Send(ctx, session.ID, anthropic.BetaSessionEventSendParams{
    Events: []anthropic.BetaManagedAgentsEventParamsUnion{{
        OfUserMessage: &anthropic.BetaManagedAgentsUserMessageEventParams{
            Content: []anthropic.BetaManagedAgentsUserMessageEventParamsContentUnion{{
                OfText: &anthropic.BetaManagedAgentsTextBlockParam{
                    Text: "Draft this week's pickup schedule",
                },
            }},
        },
    }},
})
```

These types belong to the SDK's `Beta` namespace. The session's event stream should already be open when this call runs, since it delivers only events that occur after it opens.